**Q: I went looking for an `api_keys.deactivate()` method in Anthropic's Python SDK. What's the right call for the Admin API?**

Deactivation goes through `update`. Call `client.organization.api_keys.update` with the key's ID, which starts with `apikey_`, and set `status="inactive"`. The same Claude Admin API call renames a key when you give it a `name` argument, so you can do both at once:

```python
client = anthropic.Anthropic()

api_key = client.organization.api_keys.update(
    "apikey_01Rj2N8SVvo6BePZj99NhmiT", status="inactive", name="Old staging key"
)

print(f"name: {api_key.name}")
print(f"status: {api_key.status}")
```

The returned object carries the key's `id`, `name` and `status`, which lets your script confirm the change. If you only know the key's name, look up its ID with `client.organization.api_keys.list`.